# A pairing session on a first custom Agent Skill

Two engineers are building an Agent Skill, a bundle of instructions and scripts that runs through the Claude API's code execution tool, using the Python SDK.

**Junior:** My script fetches exchange rates from a web service. Will that run?

**Senior:** No. Skills execute in the code execution container, which has no network access, so external API calls are impossible.

**Junior:** It also installs a library on startup.

**Senior:** Remove that step. Runtime installation is unavailable, and only pre-installed packages can be used. Each request also gets a fresh, isolated container unless it specifies an existing container ID.

**Junior:** I upload several versions a day. Must I edit the request each time?

**Senior:** During development, set `version` to `"latest"` and the newest upload is used automatically. Production should pin a specific version.

**Junior:** How do I separate Skill problems from other bad requests?

**Senior:** Catch `anthropic.BadRequestError`, check its text for `"skill"`, and re-raise everything else.

```python
import anthropic

client = anthropic.Anthropic()

try:
    response = client.messages.create(
        model="claude-opus-5-6",
        max_tokens=4096,
        container={
            "skills": [
                {
                    "type": "custom",
                    "skill_id": "skill_01AbCdEfGhIjKlMnOpQrStUv",
                    "version": "latest",
                }
            ]
        },
        messages=[{"role": "user", "content": "Convert these totals"}],
        tools=[{"type": "code_execution_20250825", "name": "code_execution"}],
    )
except anthropic.BadRequestError as e:
    if "skill" in str(e):
        print(f"Skill error: {e}")
    else:
        raise
```